One API for both an on-device model and a server-side one is what developers on iOS 27, macOS 27, visionOS 27, and watchOS 27 (beta) were offered on June 9, 2026. Within Apple's Foundation Models framework, Claude appears as a `LanguageModel` that runs on the server side and is called through `LanguageModelSession`, just as Apple's on-device model is. The piece that adds it is Anthropic's Swift package, which was released in beta.